**`cues` in a Claude Code mod's theme sound**

`cues` holds the short event sounds in the `sound` a mod passes to `$.theme.set`. The Claude Desktop app's Code tab (Claude Code v2.1.329 or later) plays them once the user enables sound:

- `cues.send`: the user sends a message
- `cues.tool`: Claude starts a tool call
- `cues.compact`: the conversation is compacted
- `cues.done`: Claude finishes a turn, unless the user stopped it or queued another message
- `cues.ask`: a permission prompt or question appears
- `cues.error`: a turn ends in an error
- `cues.click`: the user clicks background that no message, control, or panel covers